**The timestamp format in the compliance activities example**

`"2019-12-27T18:11:19.117Z"` is how a time is written in the sample 200 response from `GET /v1/compliance/activities`, the endpoint of Anthropic's Compliance API that lists activities. The date comes first, then `T`, then hours, minutes, seconds and a three-digit fraction, ending in `Z`, all inside a quoted string. Each activity sits in the response's `data` array, and the field holding this timestamp on the sample activity is `created_at`.